**Loading a test backup into a second database on Kubernetes**

*What are the actual commands to test-load an encrypted backup of self-hosted Claude Managed Agents on Kubernetes? Will whatever `pg_restore` is on my laptop do?*

Only if its major version matches your database server's. Begin by connecting to the `postgres` database as a database administrator and creating the target, taking `<database>` and `<role>` from your connection string:

```sql
CREATE DATABASE <database>_restored OWNER <role>;
```

Next, decrypt the backup with the `age` encryption tool and pipe it into `pg_restore`:

```bash
age -d -i cma-backup.agekey cma_server-<old-version>.dump.age \
  | PGSSLMODE=require pg_restore -d '<connection-string-for-restored-database>' --no-owner --exit-on-error
```

Replace the two file names with the paths of your backup key and backup. The connection string has to name `<database>_restored` as its database. A load with no error means the backup passes.